A freelancer is scoping a dispatcher's assistant for a courier company. Shifts are long, so the chat history will need condensing, and the estimate depends on who manages that: the app or the API.

The Claude API has two beta forms of compaction, which replaces older turns with a summary written by Claude. Three questions point to compaction on demand:

- Does the application need to control when compaction occurs?
- Is it unable to pause while a summary is written?
- Must it keep recent turns and their thinking?

A yes to any of them favors on demand, where the app requests the summary and swaps it in. Dispatchers cannot wait during a rush, so the freelancer chooses it. Compaction at a token threshold is the choice when the goal is for the Claude API to manage context inside ordinary requests.